**Q: My first few rounds of tuning our Claude-powered app against an eval gave big gains. Now every prompt edit does nothing. Am I just writing worse edits?**

Probably not. Hill-climbing, the loop where you analyze failures, apply a change and run a fixed eval again, rests on an assumption: each failure is caused by the artifact you are tuning, such as your prompt content. That holds while there are easy content gaps to fill. After those are filled, a growing share of the remaining failures comes from four other places: the grader, the harness that runs the cases, the way the artifact is structured, or plain variance between runs. Another round of content changes can't move failures with those causes, however well it is written.